**`pointer.down` and `pointer.age` for press effects**

`pointer.down` lets a Claude Code mod's TypeScript shader show a press with no change to the mod's state. The expression `pointer.down * (1 - pointer.gone)` equals `1` during a press and then fades. To time an effect, check every entry of `pointers` for `down` at `1` and read its `age`, the seconds since the press. A press arrives as a new pointer, so it isn't always first. This is for `Shader` backdrops in the Desktop app's Code tab, Claude Code v2.1.326 or later.

```typescript
let press = 0
for (const pointer of pointers) {
  press = max(press, pointer.down * (1 - pointer.gone))
}
```